**Can I just point Claude's token counter at a link to a 40-page PDF report to see how many tokens it will take?**

A link won't work. Claude's token counting endpoint returns an `invalid_request_error` for a `document` block whose source is `url`, and also for one whose source is `file`, even though the Messages API accepts both. PDFs follow the same rule as images here: they must be base64-encoded to be counted. In Python, read and encode the file like this:

```python
import base64

with open("/path/to/document.pdf", "rb") as pdf_file:
    pdf_base64 = base64.standard_b64encode(pdf_file.read()).decode("utf-8")
```

Send that base64 string as the document in your `client.messages.count_tokens` call. The PDF must meet the same requirements that the Messages API applies.